**Debugging a `strict: true` tool on Claude Opus 4.7. The troubleshooting advice for missing or cut-off calls doesn't seem to fit. Am I misreading it?**

You're reading advice written for different models. Anthropic's structured outputs troubleshooting entry "A strict tool call is missing or cut off" describes only models later than Claude 5.5. Claude Opus 4.7 is in the earlier group, along with Claude Mythos Preview and everything else numbered 5.5 or lower.

One piece of that entry does carry over to your model: run tools only when the response's `stop_reason` is `tool_use`. Put that check in your Claude API tool loop before executing a strict tool call, and set aside the rest of the entry while you're on Claude Opus 4.7.